**PDF Tools handles scanned documents, so it must have OCR built in, right?**

It does not. The local runtime of PDF Tools, the Claude marketplace plugin, does not currently bundle OCR (optical character recognition, which turns pictures of text into text). Its listing says optional local OCR "remains planned rather than shipped." The plugin keeps rendering and text recognition distinct: page and region renders are raster images, not OCR text. For scanned or image-heavy documents, it renders pages or regions to PNG so that host or model vision can look at them.